**`{"type": "policy"}` is shorter. Can I use it for all our ZDR marks and skip tracking list IDs?**

The two values mean different things, so pick by how the customer qualified. When you mark an end customer as eligible for zero data retention (ZDR) on a Claude user profile, the `efs_edc_20261119` key in `policy_attestations` accepts:

- `{"type": "list", "eligibility_list_id": "elst_..."}` for a customer you matched against Anthropic's eligibility list. The ID names the list version that you used for the match.
- `{"type": "policy"}` for a customer who meets criteria that Anthropic approved in writing.

If your organization has to name a list version, sending the `policy` value returns a `400` error. Either value goes in a `POST /v1/user_profiles/{id}` request with the `platform-efs-attestation-2026-11-05` beta.